**Q: Another team at my company already federates their Azure app with the Claude API. We share their Entra tenant. Should I make my own audience registration for my service?**

You don't have to. One Microsoft Entra app registration represents the Claude API audience for the whole tenant, and every workload in that tenant requests tokens for it. Ask that team for its `APP_ID`.

If it turns out none exists, the first command below creates it and returns the `APP_ID`. The last creates the service principal, without which the audience doesn't resolve in the tenant. The middle one sets the identifier URI and requests v2.0 tokens.

```bash
APP_ID=$(az ad app create --display-name claude-api-federation --query appId -o tsv)

az ad app update --id "$APP_ID" \
  --identifier-uris "api://$APP_ID" \
  --set api.requestedAccessTokenVersion=2

az ad sp create --id "$APP_ID"
```